Manufacturer battery figures are often optimistic, and a strong spec list says little about what owners dislike. Before deciding, a shopper can get real-world battery tests drawn from reviews, as well as a summary of what actual buyers commonly praise and complain about. Both are follow-ups to a product comparison in Claude in Chrome, the paid-plan browser extension. A prompt might ask, "Can you check reviews and tell me if there are any common complaints I should know about?"